**What `2 idle agents` means in Claude Code**

A row reading `2 idle agents` stands for two idle teammates folded together, as happens when five are idle: three keep individual rows and the remainder share a counting row. Folding starts only above three simultaneously idle teammates, and it never absorbs a teammate that is working or whose transcript you have open. Enter on the selected counting row reveals the hidden entries, and Esc folds them back. The row belongs to the agent panel used by agent teams, an experimental Claude Code feature.